# Worked Example: An Enterprise Owner Enables Both Cowork Browsers

Dana is the Primary Owner of an organization on the Claude Enterprise plan. Before September 10, 2026, she decides that staff should have both ways for Claude to use the web in Claude Cowork: the built-in browser in the Claude Desktop app, and Claude in Chrome, the extension that works in a user's own Chrome browser.

**Checking defaults.** On Enterprise, the built-in browser is off by default at launch, and from September 10, 2026 it turns on by default unless the organization has turned it off. Claude in Chrome is also off by default on Enterprise. A Team plan would differ: Claude in Chrome is on by default there, and so is the built-in browser as it rolls out.

**Enabling the built-in browser.** The change is made by an Owner or Primary Owner, so Dana signs in to Claude, finds **Built-in browser** in Organization settings, and turns it on.

**Enabling the extension.** Claude in Chrome is managed separately, in Organization settings > Claude in Chrome. Dana turns it on there and configures site allowlists and blocklists, which apply when Claude works in the extension.

**Telling staff.** Enterprise users aren't notified automatically when the built-in browser is turned on, so Dana posts an internal announcement.

**What staff see.** With both enabled, each person chooses through the **Preferred browser** toggle in Settings > Cowork. An employee without the extension gets the built-in browser, and anyone already using Claude in Chrome keeps it as preferred.